Booking tickets and similar personal errands are a weaker area than work for Anthropic's proactive agent. The difference comes from its design: the core functionality of Claude Duet centers on work. This is a known limitation of the research preview, so expect personal errands to be not quite as strong as jobs like a meeting brief or an email draft.